A function that accepts or returns a `.with_raw_response` result needs a new type hint once the `anthropic` Python SDK moves from 0.x to 1.x. The correct names live at the top level of the package: `anthropic.APIResponse` for sync clients and `anthropic.AsyncAPIResponse` for async clients. They take the place of `LegacyAPIResponse`, which 0.x code imported from `anthropic._legacy_response`, in import statements as well as annotations.